`claude-opus-4-8` is one of six 4.x models that support parallel tool use, the Claude API feature in which one response can contain multiple tool calls. The other Opus entries are `claude-opus-4-7`, `claude-opus-4-6` and `claude-opus-4-5-20251101`. Sonnet is represented by `claude-sonnet-4-6`, and Haiku by `claude-haiku-4-5-20251001`.